**Choosing a valid identifier for a CI service account**

`ci-research-20260826-180659` is an acceptable label for a new service account, the non-human member that CI jobs and backend services use in a Claude Console organization. `Deploy Pipeline` is not, since capitals and spaces fall outside the allowed characters: lowercase letters, digits, and hyphens. The value also has to be unique within the organization. These rules apply to the `name` argument of the Admin API call `client.beta.organization.service_accounts.create()` in the Anthropic Python SDK (1.1.0 or later), which runs only with an `org:admin` OAuth token.